A game studio's developer added caching, trimmed tool results and swapped models for its Claude-powered character dialogue in a single commit. Spend dropped and the dialogue got worse, and she can't tell which edit caused which result.

The `/claude-api cost-optimize` workflow for the Claude API delivers its changes as one diff per lever, a lever being a single cost-reducing technique. Keeping them apart lets each effect on cost and quality be attributed to the edit that produced it. The diffs are numbered in application order:

1. Free wins, which cut cost without lowering output quality, such as prompt caching.
2. Effort and budgets.
3. Model choice.

Under that scheme her commit becomes three diffs, with the model swap last. Each one can be checked against an eval and then kept or reverted separately.